**Q: What exactly does the token request look like in the Zoom plugin's sample WebSocket client?**

In the example `ZoomWebSocketClient` from the Zoom plugin (partner-built, in Anthropic's knowledge-work-plugins repository), `getAccessToken()` obtains a Server-to-Server OAuth token with a form-encoded POST to `https://zoom.us/oauth/token`. The body carries `grant_type: 'account_credentials'` and `account_id`. The `Basic` Authorization header holds `clientId:clientSecret` encoded in base64.

```javascript
const credentials = Buffer.from(
  `${this.config.clientId}:${this.config.clientSecret}`
).toString('base64');

const response = await axios.post(
  'https://zoom.us/oauth/token',
  new URLSearchParams({
    grant_type: 'account_credentials',
    account_id: this.config.accountId
  }),
  {
    headers: {
      'Authorization': `Basic ${credentials}`,
      'Content-Type': 'application/x-www-form-urlencoded'
    }
  }
);

this.accessToken = response.data.access_token;
this.tokenExpiry = Date.now() + (response.data.expires_in * 1000);
```

The method stores `access_token` and records the expiry as the current time plus `expires_in`, multiplied by 1000 to turn seconds into milliseconds.